Claude Fable 5.2 carries a base price of $8 per million input tokens and $40 per million output tokens, four times the $2 / $10 of Claude Sonnet 5.6. Its comparative latency is Moderate, its adaptive thinking is always on, and its reliable knowledge cutoff is June 2026. On the Claude API, the effort parameter, which steers how much the model thinks, defaults to `high` for Fable 5.2. Claude Sonnet 5.6, Claude Opus 5.6, and Claude Haiku 5.5 default to `medium`.